# Tutorial: A Small `ask()` Function for Claude Opus 5.6 in Python

The function below sends one question through the Anthropic Python SDK, prints the thinking and the answer, reports input token counts, and handles three failures.

```python
import anthropic

client = anthropic.Anthropic()

def ask(question):
    try:
        response = client.messages.create(
            model="claude-opus-5-6",
            max_tokens=16000,
            cache_control={"type": "ephemeral"},
            system="You are an expert on this large document...",
            thinking={"type": "adaptive", "display": "summarized"},
            output_config={"effort": "high"},
            messages=[{"role": "user", "content": question}],
        )
    except anthropic.AuthenticationError:
        print("Invalid API key")
        return
    except anthropic.PermissionDeniedError:
        print("API key lacks required permissions")
        return
    except anthropic.RateLimitError as e:
        retry_after = int(e.response.headers.get("retry-after", "60"))
        print(f"Rate limited. Retry after {retry_after}s.")
        return

    for block in response.content:
        if block.type == "thinking":
            print(f"Thinking: {block.thinking}")
        elif block.type == "text":
            print(f"Response: {block.text}")

    print(response.usage.input_tokens)
    print(response.usage.cache_creation_input_tokens)
    print(response.usage.cache_read_input_tokens)
```

**Step 1: the content loop.** `response.content` is a sequence of typed blocks. The loop tests `block.type`, then reads `block.thinking` from thinking blocks and `block.text` from text blocks.

**Step 2: the token counts.** The top-level `cache_control` argument enables prompt caching, and three `usage` fields divide up the input. Tokens that were not cached appear in `input_tokens` and are billed in full. Tokens written to the cache appear in `cache_creation_input_tokens` at about 1.25x cost. Tokens that came from the cache appear in `cache_read_input_tokens`, and their lower price depends on the model.

**Step 3: the credential handlers.** They stay separate because they describe different problems. `AuthenticationError` reports an invalid key, while `PermissionDeniedError` reports a key without the permissions that this request requires.

**Step 4: the rate limit handler.** `RateLimitError` exposes the HTTP response as `e.response`. The `retry-after` header states the delay in seconds, and the code falls back to 60 seconds if the header is not there.